**Do I need a new agent for every conversation in Claude Managed Agents? (Go)**

*I'm new to this. Each user chat gets its own agent, right?*

No. In Claude Managed Agents, an agent is a persistent object that holds configuration such as the model, system prompt and tools. You create it once and reuse it. Each run is a session, and every session points back at the same agent.

With the Anthropic Go SDK, where these calls sit in the `Beta` namespace, call `client.Beta.Agents.New` a single time and save the ID that it returns. Then hand that saved ID to each later `client.Beta.Sessions.New` call. The session parameters carry it in the `Agent` field:

```go
Agent: anthropic.BetaSessionNewParamsAgentUnion{OfString: anthropic.String(agent.ID)}
```